# Questions a reviewer asks about the remote Microsoft 365 connector for Claude Desktop on 3P

**Who runs the connector, and what does it reach?**
Anthropic hosts it. Through it, Claude gets access to the organization's Outlook, OneDrive, SharePoint, and Teams data.

**What can it read?**
It requests delegated Microsoft Graph permissions. Among them, `User.Read` covers the signed-in user's profile. `Mail.Read` and `Mail.Read.Shared` cover the user's mailbox and shared mailboxes, while `Calendars.Read` and `Calendars.Read.Shared` do the same for calendar events. `Files.Read.All` applies to OneDrive and SharePoint files, `Sites.Read.All` to SharePoint site content, and `Chat.Read` and `ChatMessage.Read` to Teams chat messages, in each case those the user can access. A further scope, `offline_access`, allows token refresh without a new prompt. Write permissions are requested on the same consent screen.

**Does Anthropic keep that data?**
Anthropic neither collects nor stores data that transits the connector server. The data does travel through Anthropic's US-based infrastructure while in transit.

**Where does content go once Claude reads it?**
It joins the conversation, which is sent to the organization's inference provider.

**Can Microsoft 365 traffic avoid Anthropic's infrastructure?**
Yes. The local Microsoft 365 connector keeps all of that traffic between the user's device and Microsoft.

**Has the hosted server been evaluated for HIPAA compliance?**
No. An organization that follows HIPAA compliance should use the local connector instead.

**Does Anthropic's business associate agreement (BAA) extend to every provider?**
It does not cover Claude Desktop on Claude Platform on AWS or on Claude Models on Google Cloud (Anthropic managed), and enabling HIPAA readiness does not change that. Sessions on those providers must be kept free of protected health information (PHI).